**What's the beta header for Claude Managed Agents? Also, a coworker says it's only beta on the cloud platforms and already stable on the Claude API.**

The beta header is:

```
managed-agents-2026-04-01
```

Your coworker is mistaken about the status. Claude Managed Agents is in beta on every platform that supports it, and the Claude API is no exception. Four platforms are supported:

- Claude API (beta)
- Amazon Bedrock (beta)
- Claude Platform on AWS (beta)
- Claude Models on Google Cloud, Anthropic managed (beta)

Amazon Bedrock and Claude Platform on AWS are separate entries on that list, each with beta status of its own.